Sixty-four entries is the ceiling for a single domain list when restricting Claude's web tools in Managed Agents (beta). A list of 70 hosts brought over from a Messages API request would exceed it, since this limit is specific to Managed Agents. The 64-domain maximum covers both kinds of list, `allowed_domains` for permitted hosts and `blocked_domains` for forbidden ones, on either `web_search` or `web_fetch` in the agent toolset.